Client View, the Zoom Meeting SDK's full-page web mode, starts from importing `{ ZoomMtg }` from `@zoom/meetingsdk`. In the Zoom plugin's Embed Meetings guide, dependencies are then loaded with `ZoomMtg.preLoadWasm()` and `ZoomMtg.prepareWebSDK()`. Next, `ZoomMtg.init()` receives a `leaveUrl` and a `success` callback, and `ZoomMtg.join()` is called inside that callback.

```javascript
import { ZoomMtg } from '@zoom/meetingsdk';

ZoomMtg.preLoadWasm();
ZoomMtg.prepareWebSDK();

ZoomMtg.init({
  leaveUrl: 'https://your-app.com/meeting-ended',
  success: () => {
    ZoomMtg.join({
      sdkKey: SDK_KEY,
      signature: signature,
      meetingNumber: '123456789',
      passWord: 'password',
      userName: 'John Doe',
      userEmail: 'john@example.com',
      success: (res) => {
        console.log('Joined meeting', res);
      },
      error: (err) => {
        console.error('Join error', err);
      }
    });
  }
});
```